A developer at a game studio needs to point one region at a different storage bucket for Claude on Google Cloud's Agent Platform. She worries that the change will reset the other regions, or disturb the encryption key settings, unless she resends all of them.

The beta Claude API endpoint "Update Google-Managed Data Controls" does not require that. It turns a control on or off, or changes the key or bucket set for a region. Controls and regions left out of the request stay as they are.

```
POST /v1/user_profiles/{user_profile_id}/providers/google/data_controls
```

So she sends only the `storage` control (customer-owned storage) and only the region she is changing. The `cmek` control (customer-managed encryption key) and the other regions keep their current settings because her request does not mention them.